**Q: Is it right that HubSpot's marketers like Claude Cowork because it can do work while they're away from their desks?**

Yes, according to Chloe Tambe, HubSpot's Director of AI Transformation. She said Cowork's automation appeals to the Marketing team, which has hundreds of marketers in very different jobs and a real administrative load. In her words, "Cowork gives us the ability to schedule and run tasks even when people are offline, taking busywork off their plates so they can focus on actually being marketers." She added that a thought partner working alongside the team, not just on demand, is a meaningful shift.